The Braze connector for Claude shows two integration tools on its marketplace listing at claude.com/marketplace/plugins/braze:

```
get_integration_list
get_integration_job_sync_status
```

Both names begin with `get_`, and integrations are not among the areas covered by the connector's limited write support, which extends to content blocks, email templates, and media library asset uploads.